**Claude Code versions that export telemetry only where the variables say**

Claude Code versions before 2.1.331 send OpenTelemetry data only to the place named by variables, so filling in the OTLP fields in the Enterprise Admin Console doesn't direct their export. On a computer that uses `allowedAdminConsoleOrgUUIDs`, the threshold is 2.1.336 instead. An admin who keeps managed settings alongside the console therefore waits for every computer to reach its threshold before taking out the `OTEL_` variables and `CLAUDE_CODE_ENABLE_TELEMETRY`.